More than 46,000 clinical users, caring for 24 million patients in 50 states, work on one primary care platform that combines a clinical electronic health record (EHR) with billing. Its AI-native solutions are aimed at independent practices, at direct primary care and concierge clinics, and at primary-care-led enterprises. That platform is Elation Health, a company profiled in Anthropic's customer stories for its use of Claude.